`web_fetch_requests`, found under `usage.server_tool_use` in a Claude API response, gives the number of fetches made by Claude's web fetch tool:

```json
{
  "usage": {
    "input_tokens": 25039,
    "output_tokens": 931,
    "cache_read_input_tokens": 0,
    "cache_creation_input_tokens": 0,
    "server_tool_use": {
      "web_fetch_requests": 1
    }
  }
}
```

The fetches themselves carry no additional charge, so budgeting comes down to tokens. Expect roughly 2,500 tokens for an average 10 kB webpage and roughly 25,000 tokens for a large 100 kB documentation page.